**Without streaming, Claude's `tool_use` block gives me `input` as a neat object. Will each streamed event hand me an object too?**

No. When the Claude Messages API streams a `tool_use` content block, its deltas are partial JSON strings. Each `content_block_delta` event has a delta of type `input_json_delta`, and the fragment sits in `partial_json`:

```json
{"type": "content_block_delta","index": 1,"delta": {"type": "input_json_delta","partial_json": "{\"location\": \"San Fra"}}
```

This fragment breaks off inside a string value, with no closing quote or brace, so it isn't valid JSON alone. Collect the `partial_json` strings for the block in order and parse the combined string once the block's `content_block_stop` event has arrived.